**My parser for Amazon Bedrock memory versions treats `redacted_by` like `created_by` and expects agent sessions there too. Is that correct?**

No, `redacted_by` is never a session, because no memory tool redacts. In Managed Agents memory stores on Amazon Bedrock (beta), an agent's session can appear in `created_by` as the author of a change, but the caller in `redacted_by` is a person, an IAM role, an IAM user or an AWS account's root user. The companion field `redacted_at` is a date-time that says when the redaction happened. Your parser should also accept `null` in both fields, which is their value on any version that hasn't been redacted:

```json
{
  "redacted_at": null,
  "redacted_by": null
}
```